**We ran out of budget partway through latency testing on the Claude API. I assume the report only covers what we measured?**

It also covers what you didn't get to. However a measured latency-optimization search on an eval ends, the report lists three kinds of untested work: levers not tried, configurations not run and combinations not crossed. A configuration is one mix of model, effort and thinking, and a combination is a set of changes switched on together. Give each item its expected size and the cost to test it. This holds whether the plan finished, the target was met, the budget or time ran down to what was held back, or someone stopped the search.